# Design note: decisions to make before an MCP App ships an export button

An MCP App's UI runs in a sandboxed frame in Claude, and each rendered instance is called a view. Exports go through `app.downloadFile` in `@modelcontextprotocol/ext-apps` 1.1.2 or later, and the user confirms them in the **Download file** dialog. Four design choices prevent avoidable failures and misleading messages.

**Whether to show the button.** Downloads aren't available everywhere a view can appear. Where Claude doesn't offer them, a request fails with code `-32601` and the message `Method not found`. Read `app.getHostCapabilities()?.downloadFile` after `app.connect()` resolves, each time a view starts, and show the export control only when it's set. Otherwise, present the content as something like copyable text.

**Which files to export.** Claude refuses a file whose name ends in an extension on its blocked list. Programs, installers, shortcuts, and some script types are on that list, so an export feature shouldn't depend on delivering them.

**How long to wait.** The MCP Apps SDK waits 60 seconds for a result by default. For a longer wait, put `timeout` in the second argument, measured in milliseconds. In TypeScript, with `contents` holding the files:

```ts
const { isError } = await app.downloadFile({ contents }, { timeout: 600_000 });
```

**What to say after a timeout.** When the SDK stops waiting, the dialog can remain on screen with a **Download** button that still works. The app therefore shouldn't report that nothing was saved. A status line such as "The download couldn't be confirmed." stays accurate whether or not the user clicks **Download** later.